One deployment directory can have more than one Compose project, which matters when you stop a departing Docker Compose install of a Claude Enterprise MCP tunnel. After running `docker compose stop tunnel-client && docker compose down` there and removing the install's daily renewal from the host's schedule, check `docker compose ls -a`. Each additional project from that directory needs its own stop, targeted with the `-p <name>` option in both halves:

```bash
docker compose -p <name> stop tunnel-client && docker compose -p <name> down
```